For a report that runs over more than one page, elements are appended in order to a `story` list: a styled title, a spacer, body text, a page break, then the next page's heading and content. Calling `doc.build(story)` turns the list into `report.pdf`. The `pdf` skill in the research-agent demo of anthropics/claude-agent-sdk-demos does this with `SimpleDocTemplate` from reportlab's Platypus module.

```python
from reportlab.lib.pagesizes import letter
from reportlab.platypus import SimpleDocTemplate, Paragraph, Spacer, PageBreak
from reportlab.lib.styles import getSampleStyleSheet

doc = SimpleDocTemplate("report.pdf", pagesize=letter)
styles = getSampleStyleSheet()
story = []

title = Paragraph("Report Title", styles['Title'])
story.append(title)
story.append(Spacer(1, 12))

body = Paragraph("This is the body of the report. " * 20, styles['Normal'])
story.append(body)
story.append(PageBreak())

story.append(Paragraph("Page 2", styles['Heading1']))
story.append(Paragraph("Content for page 2", styles['Normal']))

doc.build(story)
```